**Code review: bumping the Anthropic Go SDK to 2.6.0 in a traced service**

The pull request moves a Go service from `anthropic-sdk-go` 1.80.0 to 2.6.0. The service registers a global OpenTelemetry tracer provider at startup, and the author added one client option:

```go
option.WithoutOpenTelemetry()
```

**Comment 1: confirm the intent of this option.** The upgrade crosses 1.81.0 (2026-10-14), which brought native OpenTelemetry support. Because the service has a global tracer provider, the SDK would create spans through it and they would leave with the rest of our traces; the global propagator would also add trace context headers to requests. This option disables that tracing. If we want to see SDK calls in our traces, delete it.

**Comment 2: there is a configuration route too.** Setting `ANTHROPIC_OPEN_TELEMETRY=false` in the environment also disables the SDK's tracing. If only one deployment should run without SDK spans, the variable achieves that with no code change.

**Comment 3: replace the string matching on errors.** The handler still searches error text for substrings. Version 2.6.0 (2026-11-04) added `ErrorCode` constants and put `Message`, `ErrorCode` and `Details` on `Error`. It also introduced error details types and new error type values. Compare the error's `ErrorCode` against the constants and log `Message`.

**Comment 4: the workspace lookup can be narrower.** The helper lists every workspace and discards most of them. The same 2.6.0 release added an `ids` filter to list workspaces, which suits a caller that already knows which ones it wants.